**Q: I assume `RUNBOOK.md` is what gets loaded as the entrypoint for the macOS Video SDK skill in the Zoom plugin, so every skill has to have one. Correct?**

No. The Video SDK macOS 5-Minute Preflight Runbook, part of the partner-built Zoom plugin for Claude in Anthropic's knowledge-work-plugins repository, names `SKILL.md` as the skill's entrypoint. About its own status it says: "This runbook is an operational convention (recommended), not a required skill file."

The two files therefore have different standing. `SKILL.md` is where the skill begins, while `RUNBOOK.md` is a recommended checklist to work through before deep debugging of a Zoom Video SDK integration on macOS.